The "acceleration effect" is a prediction about AI and security made by Todd Lohr, KPMG US Vice Chair and Head of Client Technology & Innovation, in an interview that Anthropic published on November 23, 2026. Lohr expected it to appear over the next several months. His reasoning was that as AI lets organizations identify vulnerabilities and risks faster, AI will also become increasingly important to responding at that same speed.